One global counter guards all of a toy manufacturer's calls to Anthropic's Compliance API, set just under 600 per minute. Some calls still come back as 429 while the counter shows room.

The counter models only the shared limit, which is 600 requests per minute per parent organization across every `/v1/compliance/*` endpoint. Four kinds of request face an additional limit:

- The remote session endpoints (sessions run in the cloud) have a second request budget.
- The remote session list with `order_by=updated_at` has a lower limit for that order.
- The Security posture endpoint has a lower limit of its own.
- Project and file deletes in the new projects experience draw on a delete budget.

The endpoints for local sessions, which run on users' machines, count only against the shared limit. The developer keeps the counter and adds 429 handling that honors `retry-after` on these four paths.